Before approving a new integration at his logistics company, Tomasz asks the engineering lead a simple question: when Claude fetches an error report for someone in a channel, whose Sentry login is it using? He assumes it borrows the account of whoever asked.

That assumption is wrong for Claude Tag's Sentry connector, the link that lets Claude pull errors and stack traces into incident threads. Claude connects with its own credential, not a person's. The credential is a token created in Sentry, preferably an internal-integration token scoped to the projects Claude should read, and it goes into the connect form field called **Claude's auth token**.

To learn what Claude can see in Sentry, Tomasz should therefore look at the scope of that token, not at the login of the engineer who typed the request.